A newsroom already has a working sandbox for its fact-checking agent, and a developer wants a new headline-drafting agent to run in the same one. He starts copying the sandbox's settings into a fresh YAML file next to the new agent.

In Claude Managed Agents, Anthropic's hosted agent service, the sandbox configuration is called an environment, and one environment is reusable across agents. Writing an environment file and passing it to `ant apply`, the `ant` CLI's sync command, would create a second environment. He should write no environment file and leave it out of the command:

```sh
ant apply agents/headlines.md
```

Wherever an environment has to be named, he supplies the existing `env_...` ID. That covers the `environment_id` argument of `sessions.create()` in runtime code, and the `environment_id` field in a deployment file if the agent runs on a schedule.